**`wheelScrollAccelerationEnabled` in Claude Code**

`wheelScrollAccelerationEnabled` is the Claude Code setting that turns fullscreen scroll acceleration back on when it is set to `true`. It matters because Claude Code 2.1.352 changed that acceleration to be off by default in three terminals, namely Terminal.app, Ghostty and Rex.